To pull a household's transactions from Schwab for a chosen period, a request needs a start and an end together, given as `filterStartDate` and `filterEndDate`. Sending only one of the pair is refused, whichever one it is, while omitting both returns the default window. The Claude for Financial Advisors plugin records this both-or-neither rule for the tool `schwab-as-list-transactions`.